**Worked example: following one ID token through manual verification**

Suppose an app uses Sign in with Claude and verifies ID tokens in its own code. Anthropic signs every such token, with ES256 or RS256, so that the app can establish that the token is real. This app's **Settings** tab in the Claude Console shows ES256 as the **ID token signing algorithm**, and no switch is under way.

A token arrives. Its header has two fields that matter here: `alg`, the algorithm used, and `kid`, the key used.

First, the app reads `jwks_uri` from the discovery document and fetches the keys published there. Next it inspects `alg` and finds ES256, which agrees with the Console setting, so it continues. Had the header said RS256, the app would have refused the token at this point, since RS256 alongside ES256 is acceptable only while an algorithm switch is in progress.

The app now searches its keys for one that has the header's `kid` and the header's `alg`. Assume none does. Key rotation can explain this, so the app downloads the keys a second time. If the fresh set contains a match, it passes that key to a cryptography library and verifies the signature. If the fresh set also lacks a match, the token is rejected.

With the signature verified, the app moves on to the token's claims.

This flow describes a Beta Service: prerelease software whose endpoints, parameters, and behavior may change, and which might not suit production use.